**My best run after a Claude cost search shows a 50% saving. Is that the figure for my write-up?**

Report the mean of fresh runs, never the favorable end of a spread. One measured program on a frontier-hard eval shows the gap. On fresh-run means, the winning model and effort configuration read -46% against the same model's high effort setting and -43% against the old-model baseline. The single cheapest selection pass read -50% and -48% on those same comparisons. Quoting that pass would have overstated the savings by four and five points. Rerun your winning Claude configuration, average the costs of those new runs, and publish that average.